**Legacy ZDR versus standard retention for the 30-day rule**

Legacy ZDR (legacy zero data retention) is a Claude API data handling arrangement, and an organization that has it can still meet the 30-day retention requirement of Covered Models. It does so by enabling 30-day retention for a workspace and using the models there. Covered Models are Claude Opus 5.6 and versions 5.2, 5.1 and 5 of Claude Fable and Claude Mythos. No such step is needed in a Claude API organization with standard data retention, which satisfies the 30-day requirement as it stands.